# Python walkthrough: handling keyboard and scroll calls

The function below handles four members of the Claude API's computer use toolset, `computer_toolset_20260801`. It takes a `tool_use` block as a dictionary. `desktop` is your own wrapper around the display, not part of the SDK.

```python
def run_input_action(block: dict, desktop) -> bool:
    if block.get("toolset_name") != "computer":
        return False  # belongs to another tool
    name, args = block["name"], block["input"]
    if name == "type":
        desktop.enter_text(args["text"])
    elif name == "key":
        for _ in range(args.get("repeat", 1)):
            desktop.press(args["text"])
    elif name == "hold_key":
        desktop.hold(args["text"], args["duration"])
    elif name == "scroll":
        desktop.wheel(args["scroll_direction"], args["scroll_amount"],
                      at=args.get("coordinate"), modifiers=args.get("text"))
    else:
        raise NotImplementedError(name)
    return True
```

The first check exists because a custom tool could also be called `key` or `type`. The final branch covers members that you withheld or didn't build, including any that a later toolset version adds. The caller turns that exception into a `tool_result` with `is_error: true` for the block.

Notice how the meaning of `text` shifts. For `type` it is a literal string entered at the keyboard focus. For `key` it is a key or combination such as `"Return"`, `"ctrl+s"` or `"alt+Tab"`, pressed `repeat` times (1 to 100, default 1). `hold_key` keeps it down for `duration` seconds, up to 300. On `scroll`, `left_click_drag` and the click members, `text` lists modifiers (`shift`, `ctrl`, `alt`, `super`, or joined like `ctrl+shift`) that must be released as soon as that action ends.

`scroll_amount` counts wheel clicks, and `scroll_direction` is `"up"`, `"down"`, `"left"` or `"right"`. If Claude, such as Claude Opus 5.5, struggles with scrollbars or dropdowns by mouse, prompt it to use keyboard shortcuts.